**My agent runs on a Node server, but the person answering Claude's question is in a browser and might take a minute. How do I make the SDK hold until they respond?**

Await a promise inside `canUseTool`, the callback that fires when Claude calls `AskUserQuestion`. The AskUserQuestion HTML previews demo for the Claude Agent SDK (TypeScript) does it this way: the server forwards the question to the browser over WebSocket, stores the promise's resolver in a `Map`, and awaits.

When the browser's answer arrives, the server resolves that promise. The callback then returns the answer in `updatedInput.answers`:

```ts
{ behavior: "allow", updatedInput: { questions, answers } }
```

With that return value in hand, the SDK continues the run.